**Design note: two layers of approval for iOS simulators in Claude Code Desktop**

The iOS Simulator pane (public beta on macOS; Pro, Max, Ultra, Team, and Enterprise plans; not offered with third-party providers or in Enterprise organizations with a HIPAA configuration enabled) separates device consent from approval of certain actions.

**Layer one: consent per device.** The first time Claude uses a simulator, the desktop app asks you to allow it, though it might not ask in Bypass permissions mode. The consent covers controlling that device and taking screenshots of it. With access, Claude can receive screenshots and app debugging data, including the text of on-screen elements. Screenshots go to Anthropic under your normal conversation retention settings, which is why you shouldn't sign in to real accounts on that device. After you allow it, tapping, typing, and taking screenshots run without prompts.

**Layer two: the session's permission mode.** Three actions keep following the permission mode on an allowed device, each for its own reason:

| Action | Reason |
| --- | --- |
| Opening a URL, such as a deep link or a page in the device's Safari | A URL can carry data off the device |
| Building the app | `xcodebuild` runs the project's build scripts on your Mac |
| Installing and launching the app | Claude can run any app it names, not only the one you're building |

Checking on a build that is already in progress doesn't prompt.

**Overrides.** Strict sandbox mode can block all three actions: when Bash sandboxing and strict sandbox mode are on in user, project, or local settings, Claude's simulator tools refuse them. To remove Claude's simulator tools altogether, turn off simulator access in the desktop app's settings.